**I've put everything in the Files API, so payload size is solved and I can always pack 600 images into a Claude request. Any holes in that plan?**

There are two. The 600-image ceiling is not universal: models with a 200k-token context window accept 100 images per API request, and all other models accept 600.

Also, referencing uploads by `file_id` keeps the payload small, which helps with the request size limit (128 MB on the first-party Claude API, with other platforms setting their own) that can be reached before the image count is. Even so, a request holding many large images can fail short of 600. Reduce their dimensions or file sizes, for example by downsampling, before you upload them.